**Q: Am I reading this right? Anthropic's email-agent demo doesn't want a general-purpose "send-email" action, even though that seems more reusable?**

You have it right. In the email-agent demo of the claude-agent-sdk-demos repository, actions are one-click templates that users trigger from chat, and the action-creator skill's best practices ask for templates tailored to the user's actual vendors, customers, teams and processes. Names should be specific and reflect the operation, and "send-email" is the skill's own example of a name that is too generic. A file would be called `send-payment-reminder-to-acme.ts` instead of `send-email.ts`.

The details that change from one run to the next, such as an invoice number, become parameters. For those, the skill asks for rich parameter schemas that define clear types with descriptions.